**DocuSeal in Claude: can it handle several signers, and how do I find out who still hasn't signed?**

Several signers are supported. The DocuSeal plugin for Claude can send documents to multiple signers via email. For follow-up, it can search submissions that are either signed or pending, and it offers three ways to look them up: by the submitter's name, by email, or by template. To check on one person, ask Claude to search DocuSeal submissions using that person's name or email address. To review what has gone out from a particular form, search by its template and look at the pending submissions.